**YAML frontmatter in a Claude skill**

Every Claude skill has a `SKILL.md` file with YAML frontmatter, a set of fields between `---` delimiters. Anthropic's Complete Guide to Building Skills for Claude sorts these fields into required and optional ones and lists what they may and may not contain.

Only two fields are required. The `name` is written in kebab-case, and the `description` says what the skill does and when to use it, with specific trigger phrases:

```yaml
---
name: skill-name-in-kebab-case
description: What it does and when to use it. Include specific trigger phrases.
---
```

Three more fields are optional. `license` is for open-source skills, `allowed-tools` restricts tool access, and `metadata` holds custom fields:

```yaml
name: skill-name
description: [required description]
license: MIT # Optional: License for open-source
allowed-tools: "Bash(python:*) Bash(npm:*) WebFetch" # Optional: Restrict tool access
metadata: # Optional: Custom fields
  author: Company Name
  version: 1.0.0
  mcp-server: server-name
  category: productivity
  tags: [project-management, automation]
  documentation: https://example.com/docs
  support: support@example.com
```

The guide's security notes permit any standard YAML type: strings, numbers, booleans, lists and objects. The `tags` line above is a list, for instance. Custom metadata fields are also allowed, as are long descriptions, which can run up to 1024 characters.

Three things are forbidden. XML angle brackets (< >) are barred as a security restriction. Code execution in YAML is ruled out, because safe YAML parsing is used. A skill may not be named with a "claude" or "anthropic" prefix, since those prefixes are reserved.